**Q: Are configuration overrides for the browser tools in the Claude Messages API one shared object, or does each tool get its own?**

They are defined per tool. The Claude Messages API has separate config override objects for browser tools, including these three:

- `BrowserCloseTabConfig` holds the config overrides for `close_tab`.
- `BrowserDoubleClickConfig` holds the config overrides for `double_click`.
- `BrowserFileUploadConfig` holds the config overrides for `file_upload`.

These config objects are distinct from the input objects with similar names. `BrowserCloseTabInput`, for instance, is the input of a `close_tab` call and names the tab to close, whereas `BrowserCloseTabConfig` carries that tool's config overrides.